**I'm new to Zoom development. My app needs to schedule webinars and also post chat messages. Which reference files in the Zoom plugin's REST API skill should I read?**

Read `references/webinars.md` for webinar management and registrants, and `references/team-chat.md` for Team Chat messaging. The two sit in different groups of the `build-zoom-rest-api-app` skill, which belongs to the partner-built Zoom plugin in anthropics/knowledge-work-plugins. Webinars fall under Core APIs, a group of six references covering meetings, users, webinars, cloud recordings, reports and accounts. Team Chat is one of five Communication references, alongside interactive chatbots (`references/chatbot.md`), Zoom Phone (`references/phone.md`), Zoom Mail (`references/mail.md`) and Zoom Calendar (`references/calendar.md`).